**`client.messages.create` arguments to change from Claude Opus 4.6 to Claude Opus 5.6 (Python)**

`client.messages.create` in the Python SDK needs three edits when a Claude Opus 4.6 call with `thinking={"type": "enabled", "budget_tokens": 10000}` migrates: a new `model`, an adaptive `thinking` type and an added `output_config`.

```python
client.messages.create(
    model="claude-opus-5-6",
    max_tokens=16000,
    thinking={"type": "adaptive"},
    output_config={"effort": "medium"},
    messages=[{"role": "user", "content": "..."}],
)
```

`medium` is only where testing begins. Try `low`, `high`, `xhigh` and `max` on your own tasks too, and don't derive a level from the 10000.